When captured session media needs to reach an external live-streaming destination, the Zoom plugin for Claude has a pattern for the job on Linux. Its guidance reads: "Use this pattern when you need to relay captured session media to an external live-streaming destination." The steps it refers to are to capture raw audio/video, mux/encode as needed, and push to an RTMP or WebRTC destination. That advice comes from the Live Streaming (Linux) example in the plugin's video-sdk skill, which covers the Zoom Video SDK and is found in anthropics/knowledge-work-plugins.